`onCustomizedLocalRecordingSourceNotification`, `onEnableAndStartSmartRecordingRequested` and `onSmartRecordingEnableActionCallback` are callbacks on the Zoom Meeting SDK's `IMeetingRecordingCtrlEvent`. The first is used for custom UI recording layouts. The other two concern smart recording: one for a smart recording request and one for the smart recording enable action. The partner-built Zoom plugin's Windows local recording example declares them as follows.

```cpp
virtual void onCustomizedLocalRecordingSourceNotification(
    ZOOMSDK::ICustomizedLocalRecordingLayoutHelper* layout_helper
) override;

virtual void onEnableAndStartSmartRecordingRequested(
    ZOOMSDK::IRequestEnableAndStartSmartRecordingHandler* handler
) override;

virtual void onSmartRecordingEnableActionCallback(
    ZOOMSDK::ISmartRecordingEnableActionHandler* handler
) override;
```